**MCP protocol logging (deprecated)**

Protocol logging is a server feature of the Model Context Protocol (MCP), and it is deprecated as of protocol version `2026-07-28`. New implementations should choose one of two alternatives. Servers on the stdio transport, which communicates over standard input/output streams between local processes, can log to `stderr`. The other option is to use OpenTelemetry.